**I thought bypass permissions mode meant Claude never stops to ask**

*I've used Claude Code for ages and always understood bypass mode as no prompts at all. Today I started a long task in a Claude Desktop Code session, went for coffee, and came back to an approval request. Is that a bug?*

Probably not. Bypass permissions mode doesn't remove every prompt in a Claude Desktop Code session. Sandboxed shell commands that read outside the working directories can still ask you first when `blockReadsOutsideWorkingDirectories` is on and `sandbox.autoAllowBashIfSandboxed` is off.

The first key limits reads beyond the working directories. The second is a Claude Code setting that, when `true`, lets most sandboxed commands run without asking, and it's off by default. Check whether the waiting command reads a path outside your working directories.